**Off by default, and the same for every result**

Two rules decide whether a Claude Messages API request gets citations for the retrieved passages it contains. First, nothing is cited unless the request asks for it, since the starting state is disabled. Second, the choice covers the whole request: three passages with citations on and a fourth with them off produce an error. Both rules concern the `citations` object on `search_result` blocks. In Python, a retrieval pipeline can stamp the same value on each block before sending:

```python
for block in search_results:
    block["citations"] = {"enabled": True}
```

Here `search_results` is the application's own list of `search_result` dictionaries.